**Q: A few of our developers already added our plugin repo to Claude Desktop by hand. If IT now configures it centrally, will they end up with duplicates? And how will people recognize the official one?**

They won't see both copies. In Claude Desktop on 3P, a plugin marketplace (a `marketplace.json` catalog of plugins) that your organization configures replaces a user-added marketplace with the same `repo`, `url`, or `name`. A match on any one of the three is enough. If a developer added `acme-corp/claude-plugins` and your entry has that `repo`, your entry takes its place.

Users can identify the official marketplace on the **Plugins** page in Claude Desktop, where it appears as its own section labeled **Managed by your organization**.